Engineers at a logistics company on an Enterprise plan kept messaging Marta, their admin, in late December: friends elsewhere were using newer Claude models in Claude Code, yet their own sessions still ran the old ones.

Nothing was broken. With Claude Code 2.1.354, released December 21, 2026, Opus 5.6 and Sonnet 5.6 were off at first on Enterprise plans, and an admin had to turn them on. The decision was Marta's.

Once she enabled them, the model aliases `opus` and `sonnet` used the 5.6 models, and so did the Opus 5.5 and Sonnet 5.5 picks that people had saved. The default model was handled separately: the release set the Enterprise default to stay on Opus 5.5 until January 5, 2027. Engineers who had never picked a model would therefore keep seeing Opus 5.5 until that date.